**New to this: since the 1-hour option in Claude prompt caching costs more, I assume it's the faster tier?**

It isn't a faster tier. The 5-minute cache and the 1-hour cache behave the same with respect to latency. What `"ttl": "1h"` in `cache_control` changes is how long the entry lasts, not how quickly it is served. With either duration you generally see improved time-to-first-token, the wait before the response starts arriving, for long documents.

The longer duration helps latency only indirectly: if a follow-up prompt is sent more than 5 minutes later, the 1-hour entry can still be there to hit. Choose between the two by how far apart your requests are.